Every time a salesperson closes a contract, Aisha in customer success opens a new project by hand, and some weeks she hears about the win days late. Down the hall, an engineering lead has a similar chore whenever a defect becomes urgent.

Both work in Fibery, a modular work platform, and the Fibery plugin for Claude lets them hand this routine work over. According to the plugin's listing in the Claude marketplace, users set up rules and buttons in plain words. The listing's two examples match their cases: "when a deal is won, create the onboarding project; when a bug turns critical, assign it and set a due date." Each example names a condition and then the action that follows it. Aisha can state her rule to Claude in the same form, as an ordinary sentence.